PAR, short for pushed authorization request, moves the sign-in values of Sign in with Claude off the browser's URL. Your back end sends them straight to `auth.claude.com` together with its client assertion, a short-lived JSON Web Token issued by your identity provider. The reply holds a short-lived `request_uri`. From then on, the browser carries two things only: your client ID and that `request_uri`. A public client has no client assertion and omits it. Signing in with Claude is in beta, so endpoints and parameters can change.